**Turning off prompt suggestions for Claude Code in VS Code**

People who use Claude Code through its VS Code extension and would prefer not to see prompt suggestions can disable them with an extension setting. The one to look for is `claudeCode.promptSuggestions`. This control became available on November 16, 2026, when version 2.1.326 of Claude Code came out.